Moving QuickBooks work in Claude to a replacement connector takes three steps, and disconnecting the old connector is the final one. A user begins by connecting Intuit QuickBooks (accountants use Intuit Accountant Suite [Beta]), then carries over automations and skills. The wording in the old connector's listing is: "Once connected, migrate your automations and skills and then disconnect from [Retiring] Intuit QuickBooks."